**Q: I'm new to open data. I'd like to look around a portal by organization, group or tag before digging into datasets. What does CKAN MCP Server give me for that?**

CKAN MCP Server, a Claude marketplace plugin for open data portals based on CKAN (open.canada.ca is one example), has seven tools across those three areas. Organizations and groups each get a matching set of list, show and search tools, while tags get one.

- Organizations: `ckan_organization_list`, `ckan_organization_show`, `ckan_organization_search`
- Groups: `ckan_group_list`, `ckan_group_show`, `ckan_group_search`
- Tags: `ckan_tag_list`

The plugin's listing counts "organization and group exploration" among the things its tools provide, alongside dataset search, DataStore queries and metadata access.